An admin who wants to roll Claude out inside Google Docs, Sheets, and Slides does so from the Google Admin console. The rollout can cover the admin's domain, or it can be limited to selected groups. What gets deployed this way is the Claude for Google Workspace add-on, which Anthropic announced as a public beta on October 6, 2026.